**Stopping memory paths from escaping their directory**

A path like `../../etc/passwd` can lead a file backend out of the folder it is meant to manage. Since the developer's application executes the file operations for the Claude API's `memory_20250818` tool, blocking this path traversal is the backend's job. One way is to drop the leading `/memories`, resolve what remains under the base directory, and reject anything that lands outside, as this Python check does:

```python
if not str(resolved).startswith(str(self.base.resolve())):
    raise ValueError(f"path escapes memory directory: {path}")
```

The Claude Cookbook's `MemoryToolHandler` performs these steps in its `_resolve` method.